**The `openai/ui` key when migrating to MCP Apps**

`openai/ui` is the key under which a tool in an OpenAI Apps SDK app may already declare a global entry point. In Claude, entry points let people open an MCP App from the **Artifacts** page without asking Claude for it. When you migrate such an app to the MCP Apps SDK, check what else each tool needs in Claude, using "Mark a tool as a global entry point". Entry points need a connector backed by a remote server and aren't available in every organization.